Does it matter whether Claude Models on Google Cloud is Anthropic managed or Google managed when a developer wants old tool results or thinking blocks cleared from a conversation? For availability, it does not: both variants offer the capability in beta through the Messages API. A developer calling the Claude API directly, or working on Microsoft Foundry, gets the same beta support. On all of these platforms the capability goes by the name context editing.